**A two-point gap between configs**

*Asked:* Config A got 81% and config B got 83% on my Claude API eval, each from a single pass. Ship B?

*Answered:* Those numbers can't settle it yet. A single rep (one trial of each case) gives a point estimate with no error bar, so you don't know how far either score moves from run to run. Any difference smaller than that run-to-run spread is not meaningful, and your two points may fall inside it.

Make sure that the runner supports multiple reps, run both configs several times, and attach an interval to every number you report. Then compare the gap between A and B with the spread you observed.